**Q: I assumed any Claude Code version would do behind our corporate launcher. Does Claude Desktop on 3P care which one the launcher runs?**

It does. If the launcher your organization uses to start Claude Code runs a version that Claude Desktop on 3P doesn't accept, the Code session doesn't start, and Claude Desktop shows a card describing the problem. Two examples are `Your organization's launcher started a different Claude Code version`, for a version that starts, and `Your organization's launcher didn't start Claude Code`, for a much older version that exits at once.

The launcher is meant to run the Claude Code engine at the path that Claude Desktop passes to it, and not another copy of Claude Code, so confirm that yours does so.